**Q: What are Asana's AI Teammates, and where does Claude Managed Agents come in?**

AI Teammates are collaborative AI agents that Asana built to work alongside humans inside Asana projects. As Anthropic describes them, they take on tasks and draft deliverables. Claude Managed Agents, Anthropic's suite of APIs for building and deploying cloud-hosted agents, came in on the development side. According to Anthropic's April 8, 2026 announcement, the Asana team used Managed Agents to add advanced features dramatically faster than it would have been able to otherwise.